**Fetching a huge transcript from the Compliance API gave me a 429 saying too many large transcripts are being read. Did we blow our quota?**

No. That is the "Server busy reading large transcripts" error, and it isn't a rate limit or a limit on your organization. It doesn't mean you exceeded the shared limit or any other request budget.

Only one endpoint returns it: `GET /v1/compliance/apps/sessions/local/{session_id}/messages`, which reads messages of a local session (one that ran on a user's machine). It might appear for a page of a very large session, and it can occur with either `order` value. The message currently reads:

```text
Too many large session transcripts are being read at once. This is not a limit on your organization. Retry this request after the number of seconds in the retry-after header.
```